**`finish_reason` and Claude schema mismatches**

`finish_reason`, the field that reports why a response ended when Claude is called through OpenAI SDK compatibility, has no separate value for a structured outputs mismatch. The Claude stop reason `schema_enforcement_failed`, available on models later than Claude 5.5, appears there as `length`. A response that reaches the token limit shows that same value.